"Web: Performance and CPU (Meeting SDK)", a reference in the Zoom plugin for Claude in Anthropic's knowledge-work-plugins repository, asks developers to keep realistic expectations about Zoom Meeting SDK performance on the web. Its stated reason is that "browsers + multi-video rendering are CPU-heavy." Among the same general levers, it advises avoiding extra DOM or layout work around the meeting container, the page element that holds the embedded meeting.